Tool names placed in `exclude_tools` are exempt from the `clear_tool_uses_20250919` strategy: their tool uses and their results are never cleared. The option is useful for preserving important context, and by default it is not set. It belongs to context editing, the beta Claude API feature behind the `context-management-2025-06-27` header. In this edit, everything from `web_search` stays in the prompt:

```json
{
  "type": "clear_tool_uses_20250919",
  "exclude_tools": ["web_search"]
}
```